**Taking inventory for a genealogy research helper**

Before estimating the work, the maker of a family-history app lists what her agent must do: search online, pull pages, save notes, correct them, and hunt through a folder of transcribed records. She wonders how many of these she has to build.

The built-in toolset of Claude Managed Agents (beta) covers the list. It is called `agent_toolset_20260401` and contains eight tools:

- `bash`
- `read`
- `write`
- `edit`
- `glob`
- `grep`
- `web_fetch`
- `web_search`

All eight are enabled by default when the toolset is included in the agent configuration. These exact names are also the values that identify a tool in the toolset's `configs` array. Her plan needs one adjustment if she deploys on Amazon Bedrock, because `web_fetch` and `web_search` are not available there.